**Securing agents on Amazon Bedrock and other platforms**

Teams on Amazon Bedrock should not assume that every recommended agent security setting exists or defaults the same way, since some are missing and some have different defaults there. Bedrock is one of four places the feature runs, alongside Claude Platform on AWS, Claude Models on Google Cloud (Anthropic managed), and the Claude API. On all four the status is beta. The feature is Claude Managed Agents, and `managed-agents-2026-04-01` is its beta header.